Nine domains of LSEG financial data and analytics are open to the LSEG Financial Analytics Plugin: YieldBook, Time Series, Quantitative Analytics, Volatility, Options, Swaps, Curves, FX Pricing and Bond Pricing. Anyone looking for the full list of tools can consult CONNECTORS.md, the plugin's complete tool reference. All nine domains reach the plugin through one connection, the LFA MCP Server.